**`AnthropicBedrockClient`: construction and text extraction in C#**

`AnthropicBedrockClient`, in the `Anthropic.Bedrock` namespace, calls Claude on Amazon Bedrock from the C# SDK. Its constructor takes the awaited result of `AnthropicBedrockCredentialsHelper.FromEnv()`, and `?? throw` covers unconfigured AWS credentials.

```csharp
using Anthropic.Bedrock;
using Anthropic.Models.Messages;

AnthropicBedrockClient client = new(
    await AnthropicBedrockCredentialsHelper.FromEnv()
    ?? throw new InvalidOperationException("AWS credentials not configured.")
);

var response = await client.Messages.Create(new MessageCreateParams
{
    Model = "global.anthropic.claude-opus-4-6-v1",
    MaxTokens = 256,
    Messages = [new() { Role = Role.User, Content = "Hello, world" }],
});

var parts = response.Content
    .Select(block => block.Value)
    .OfType<TextBlock>()
    .Select(textBlock => textBlock.Text);
```

Claude Opus 4.6 doesn't support API version `2026-10-21` on Bedrock, so use the last major SDK version before that default.